**Stop conditions of a measured latency search**

A measured latency search weighs many speed changes to a Claude API workload against an eval, and four stop conditions can end it. In the first, the plan is complete: each planned lever has a measurement, and both the sweep of model, effort and thinking and the combinations of other changes have run. In the second, the speed target is met; a user who is present is told and asked whether to continue, with "stop here" recommended, while an unattended search simply stops. The third is budget or time falling to the held-back amount. The fourth is the user saying stop.